`otlpEndpoint`, `otlpProtocol` and `otlpHeaders` are Claude Desktop MDM keys for OpenTelemetry export: the collector endpoint (string), the exporter protocol (enum) and the exporter headers (object). Three boolean keys block categories of traffic. `disableEssentialTelemetry` blocks essential telemetry, `disableNonessentialTelemetry` blocks nonessential telemetry, and `disableNonessentialServices` blocks nonessential services. All six were included in the baseline managed configuration listed under Claude Desktop v1.3036.0 (2026-04-16).